A legal entity that contributes to Claude for Legal is counted as one Contributor along with every entity that controls it, every entity it controls, and every entity under common control with it. The party entering the agreement with Anthropic, PBC is either the copyright owner or a legal entity that the copyright owner has authorized. Version 2.2 of the project's Individual Contributor License Agreement calls this party "You."